Before turning thinking off with `thinking: {type: "disabled"}`, a Claude API client can check whether the chosen model will answer that setting with a 400 error. Models that reject it are flagged with `supported` as `false`, while models with no thinking support at all show `true`. A request can still fail after a `true` result, for example when it uses an effort level the model doesn't permit while thinking is off. The flag sits in the Models API `capabilities` object under `thinking.types.disabled`.